# Worked example: running a protected C# MCP server on a development machine

A developer wants to test an OAuth-protected MCP server at `http://localhost:3000/mcp` against an authorization server that also runs locally, without TLS.

She creates a `Microsoft.NET.Sdk.Web` project for .NET 10 (`net10.0`) with two package references: `ModelContextProtocol.AspNetCore` 2.4.0 for the MCP C# SDK, and `Microsoft.AspNetCore.Authentication.JwtBearer` 10.0.14 for token validation.

Tokens must be issued for her server, so the audience is the URL that clients connect to. Her `AddJwtBearer` options include:

```csharp
options.BackchannelTimeout = TimeSpan.FromSeconds(5);
options.MapInboundClaims = false;
options.TokenValidationParameters = new TokenValidationParameters
{
    ValidAudience = "http://localhost:3000/mcp",
    IgnoreTrailingSlashWhenValidatingAudience = false,
    NameClaimType = "sub",
    ValidAlgorithms = [SecurityAlgorithms.RsaSha256],
    // issuer and lifetime settings omitted
};
```

After `dotnet run`, her requests fail with `500`. JWT bearer authentication downloads metadata only from HTTPS addresses, and her local metadata URL uses plain HTTP. She adds `options.RequireHttpsMetadata = false`, a setting meant for development alone, and plans to remove it before deployment.

One gap remains. Servers must validate the `Origin` header under the MCP transport specification, yet the C# SDK performs no such check. She lists what the server accepts:

```csharp
string[] allowedOrigins = [serverOrigin]; // http://localhost:3000
builder.Configuration["AllowedHosts"] = "localhost;127.0.0.1;[::1]";
```

Then she registers middleware with `app.Use` that inspects requests to the MCP path. A request whose `Origin` is non-empty and missing from `allowedOrigins` gets `403`, while a request with no `Origin` continues. This blocks browser requests from other origins and protects the server against DNS rebinding.